Personal AI assistants, creative writing tools and productivity enhancers are among the needs covered by a single consumer platform serving South Korea and Japan. The services it gathers fall under three headings, which are companionship, entertainment and productivity. This three-domain arrangement belongs to WRTN, the AI aggregator whose use of Claude is described in an Anthropic customer case study.